Verifying that the Compliance API actually switched on can be done in a browser or from code. This applies to a Claude Console organization that is linked to a Claude Enterprise parent and has accepted the Enterprise Frontier Safeguards (EFS) and Enterprise Data Controls terms. In the Console, the Compliance page (`platform.claude.com/data-controls/compliance`) shows the **Compliance API** toggle locked on. From code, use the new Console Admin API key and look for `state.type` equal to `enabled` in the response from Get Compliance Settings, an Admin API endpoint.